**Lecture notes: exploring model and effort early, and what it does to the cache**

*Point one: why the exploration comes early.* For a Claude app with an eval (a test of output quality), the cost search examines model and effort together near the beginning. The eval makes it possible to detect that a stronger model at lower effort is the cheaper combination. An app without an eval follows a checklist in which the model comes last, since an unmeasured model swap is the riskiest change available. The difference in ordering is intentional.

*Point two: both axes touch prompt caching.* Prompt caching reuses the leading part of a prompt between requests, and two scoping facts tie it to the search.

- **Model axis.** The cache belongs to a single model. A cache that worked for one model is not evidence of a working cache for another.
- **Effort axis.** On the Claude Messages API, the rendered prompt is shaped by the top-level effort. This is why altering that setting partway through a conversation can invalidate all or part of the cache.

*Point three: the consequence for procedure.* A move in either direction can disturb caching, so the caching health check is repeated after every model decision and after every effort decision. Running it only for effort changes leaves the per-model scope of the cache unaccounted for.

*Discussion question.* A team holds effort fixed, changes only the model, and skips the health check. Which scoping fact did they overlook? Answer: the cache is per model.